# Worked example: listing GitHub issues with the TypeScript Agent SDK

This Claude Agent SDK script asks an agent for recent issues in a repository through the remote GitHub MCP server. MCP, the Model Context Protocol, is the open standard that gives agents external tools.

First create a GitHub personal access token with read access to the repositories you plan to query, and export it:

```bash
export GITHUB_TOKEN=YOUR_GITHUB_PAT
```

```typescript
import { query } from "@anthropic-ai/claude-agent-sdk";

for await (const message of query({
  prompt: "List the 3 most recent issues in anthropics/claude-code",
  options: {
    mcpServers: {
      github: {
        type: "http",
        url: "https://api.githubcopilot.com/mcp/",
        headers: {
          Authorization: `Bearer ${process.env.GITHUB_TOKEN}`
        }
      }
    },
    allowedTools: ["mcp__github__list_issues"]
  }
})) {
  if (message.type === "system" && message.subtype === "init") {
    console.log("MCP servers:", message.mcp_servers);
  }

  if (message.type === "assistant") {
    for (const block of message.message.content) {
      if (block.type === "tool_use" && block.name.startsWith("mcp__")) {
        console.log("MCP tool called:", block.name);
      }
    }
  }

  if (message.type === "result" && message.subtype === "success") {
    console.log(message.result);
  }
}
```

The server is registered under the name `github`, so the entry `mcp__github__list_issues` in `allowedTools` permits the tool that lists issues.

The first `if` catches the system init message and prints `message.mcp_servers`, which holds the connection status of each server. When `github` shows a `status` of `connected`, the token works. You may see `pending` instead when Claude Code has a cached tool list for the server.

The second `if` walks through `message.message.content` in each assistant message. A `tool_use` block whose name begins with `mcp__` is a call to an MCP tool, so the log shows whether the agent reached GitHub through the server. The last `if` prints the final answer.